The Claude Code Analytics API and the Claude Enterprise Analytics API are Anthropic's two product analytics APIs, and they are separate from each other. Organizations that use the Claude Platform are served by the Claude Code Analytics API, while Claude Enterprise organizations are served by the Claude Enterprise Analytics API. Each one has its own key type, and the two keys are created in different places by people who hold different roles.